**Rewriting headers in a Ruby client lambda**

*Does `Anthropic::Client` let me rewrite requests? On API version `2026-10-21` my key became a bearer token and the proxy wants the old header, but I don't want it following redirects elsewhere.*

Pass a lambda as `middleware:` in the Anthropic Ruby SDK:

```ruby
send_x_api_key = lambda do |req, nxt|
  next nxt.call(req) unless req.headers["authorization"] == "Bearer #{api_key}"
  nxt.call(req.with(headers: {**req.headers.except("authorization"), "x-api-key" => api_key}))
end

client = Anthropic::Client.new(api_key: api_key, middleware: send_x_api_key)
```

The guard handles your worry: a request that doesn't carry the key, such as one redirected to another origin, passes through untouched. Otherwise the lambda swaps `authorization` for `x-api-key`.

`Anthropic::AWSClient` takes no `middleware:` argument. With that client, pass `request_options: {middleware: send_x_api_key}` on each request.